**Questions and answers about the Field monitor quickstart for Claude Managed Agents**

*What job is this template built for?*
Its description reads: "Scans software blogs for a topic and writes a weekly what-changed brief." It suits a team that wants a recurring summary of a fast-moving technical field.

*What identifier does it go by?*
The display name is Field monitor. The console key is `field-monitor`, and the agent carries the same string as a tag:

```yaml
metadata:
  template: field-monitor
```

*Where is the agent defined?*
In one file, `agent.md`, which has two parts. The YAML frontmatter, the block between the `---` lines at the top, holds the configuration under six keys: `name`, `description`, `model`, `mcp_servers`, `tools` and `metadata`. The Markdown body after it holds the instructions that the agent follows, beginning with "You track a fast-moving technical field."

*Which model does it use?*
The frontmatter selects `claude-opus-5-6` at low effort. The template writes `model` as an object with two fields rather than as a single string:

```yaml
model:
  id: claude-opus-5-6
  effort: low
```

*Does it limit spending?*
Yes, though not in `agent.md`. The deployment file that schedules the weekly run includes a `budget` with `type: limit` and a `max_list_cost` of `currency: USD` and `amount: "500"`. Because Managed Agents counts a budget amount in cents, that ceiling is $5.